**Input** and **Output**, under **Peak tokens per minute** in the Claude Console's **Request higher limits** form, expect peak per-minute token counts for Claude Models on Google Cloud (Anthropic managed), not daily totals. Exclude tokens read from the cache when filling **Input**, since for most models those don't count toward input-token limits. Both numbers apply to each model selected in the form. When one model needs other values, write them in **What are you building, and why do you need higher limits?**.